**Q: Our team is just getting started with Claude, and a colleague mentioned hooking it up to Monte Carlo. I honestly don't know what that would let Claude do for us. Can you explain?**

According to its Claude marketplace listing, the Monte Carlo MCP server gives Claude direct access to your data & AI observability platform. An MCP server is an integration that offers Claude a set of tools, and the listing names four kinds of work for this one: querying alerts, exploring lineage, creating monitors, and evaluating AI agent performance. It describes the scope as "across your entire data stack". Several of those activities have matching entries in the tool list, such as getAlerts for alerts, getAssetLineage for lineage, and createMetricMonitorMac for monitors.